**Sample code shows `Anthropic::Client.new` with nothing inside it. Where does the key come from, and does it matter what kind of key I have?**

With no arguments, the Anthropic Ruby SDK takes the API key from the `ANTHROPIC_API_KEY` environment variable. These two clients are equivalent:

```ruby
anthropic = Anthropic::Client.new
anthropic = Anthropic::Client.new(api_key: ENV["ANTHROPIC_API_KEY"])
```

The kind of key matters in one case. When the key is a personal key or a service account key that is scoped to the organization, your requests to the Claude API also need a workspace ID, sent in the `anthropic-workspace-id` request header. The SDK has a per-request option for this, described under "Select a workspace" on the Developer API keys page.